About 150k words fit into 200K tokens, and that token count is the size of the context window on Claude Haiku 4.5. Material sent to this model may be text, images or both, while the reply comes back as text. A response requested through the synchronous Messages API is capped at 64K tokens, the max output limit for Haiku 4.5.